**Limits of the inbound IP allowlist for Claude Console and claude.ai**

An allowlist of Anthropic's inbound IP addresses (the addresses your network connects to) lets users reach Claude Console and claude.ai, but it leaves gaps. Both products pull resources from additional hosts outside those addresses. One example is sign-in, which loads a browser check from hCaptcha and can fail if that check is blocked. Add these entries so that the check can load:

```text
hcaptcha.com
*.hcaptcha.com
```